Organization-level separation is a requirement for platforms that offer Enterprise Frontier Safeguards (EFS) on Claude Platform: customers' traffic lives in one organization and the company's internal use of Claude in another. Two workspaces within a single organization don't satisfy it. The setup steps on the Verification Portal's EFS card can create or link the internal organization, and that link can't be undone. Admins should read what can block EFS for the internal organization before they accept the terms.